# Questions and answers: CDK commands and failed deploys in riv2025-long-horizon-coding-agent-demo

These answers cover the AWS CDK stack in anthropics/riv2025-long-horizon-coding-agent-demo, a repository that is archived and whose issues are no longer reviewed. They follow its infrastructure README.

**What has to be done before the first deployment?**
Three commands come first: `npm install` for dependencies, `aws configure` for AWS credentials, and `cdk bootstrap`, which is required the first time only. After that, `cdk diff` previews the changes and `cdk deploy` deploys them. Settings can be added, as in `cdk deploy -c projectName=my-agent -c environment=prod`.

**What should be checked when `cdk deploy` fails?**
The README gives four checks: the bootstrap, the AWS credentials, the CDK version and the CDK cache.

```bash
cdk bootstrap
aws sts get-caller-identity
cdk --version  # Should be 2.115.0+
rm -rf cdk.out
cdk synth
```

**Which CDK version is expected?**
Version 2.115.0 or later.

**How is the CDK cache cleared?**
Delete `cdk.out` with `rm -rf cdk.out`, then run `cdk synth`.

**How do `cdk list`, `cdk synth` and `cdk diff` differ?**
`cdk list` names all the stacks. `cdk synth` displays the synthesized CloudFormation template. `cdk diff` compares the stack that is deployed with the current state.

**Which command carries a warning?**
`cdk destroy` does. It tears down the stack, and the README marks it "WARNING: deletes resources".